**Q: My team uses an MCP SDK that is neither Python nor Go. I assumed every SDK already handled JSON Schema 2020-12 by the time it became the default. Was that so?**

The proposal didn't claim that. SEP-1613 (created 2025-10-06, status Final), which made JSON Schema 2020-12 the default dialect for schemas embedded in Model Context Protocol (MCP) messages, named only two SDKs as ready: the Python SDK, already compatible through Pydantic, and the Go SDK, with a completed explicit implementation. For the other SDKs it said that updates may be required. The author expected straightforward or out-of-the-box options to exist, judging by those examples, and suggested adding examples or opening follow-up issues after acceptance.

Because the SEP is a historical record, it doesn't tell you where your SDK stands now.